**Refused subscribers that leave listeners behind**

Hana maintains an MCP server that opens a watcher on a code repository for each subscriber. One client asked for far too many and was turned away, yet the watchers had already been created and kept running with nobody to receive their output.

The order of her steps was wrong. In the MCP Events extension (SEP-3415, Final, created 2026-10-05), `on_subscribe` is the lifecycle hook where a server author sets up the upstream listener for a new subscription. The proposal's non-normative server SDK guidance says servers SHOULD enforce the subscription limit, which is reported as `ResourceExhausted`, before they invoke `on_subscribe`. With the check placed first, a subscription that gets rejected never provisions anything upstream. Hana moves her limit check ahead of the hook, and an over-limit client now receives `ResourceExhausted` without a single watcher being opened.